The SandboxAQ plugin in the Claude marketplace lists seven tools. One is AQCat. Four have names beginning with "Aqpotency": AqpotencyPotency, AqpotencyScreen, AqpotencyScan and AqpotencySelectivity. The remaining two are Check Job Status and Check Job Results. These appear under the Tools heading on the plugin's page, which carries the tagline "Large Quantitative Models for scientific discovery".